**I've got three Secrets for the Claude Code self-hosted Agent Proxy: key, CA and TLS. How do I get them into the pod?**

Two volumes are enough. The example Kubernetes Deployment mounts the `agent-proxy-key` Secret read-only at `/etc/agent-proxy-key`. It combines `agent-proxy-ca` (the interception certificate authority) and `agent-proxy-tls` in one projected volume, mounted read-only at `/etc/agent-proxy-tls`. Both volumes use `defaultMode: 0440`.

```yaml
containers:
  - name: agent-proxy
    volumeMounts:
      - name: key
        mountPath: /etc/agent-proxy-key
        readOnly: true
      - name: tls
        mountPath: /etc/agent-proxy-tls
        readOnly: true
volumes:
  - name: key
    secret:
      secretName: agent-proxy-key
      defaultMode: 0440
  - name: tls
    projected:
      defaultMode: 0440
      sources:
        - secret:
            name: agent-proxy-ca
        - secret:
            name: agent-proxy-tls
```

Keep the three Secrets separate, so that you can replace one without reading the others. No other workload or container in the pod should share the group that reads them.